**Loading a setup script and reading its output**

To see what a cloud environment's setup script printed, look at the start checklist of the Claude Code cloud session, where the output has appeared in a scrolling box since October 23, 2026. Version 2.1.310 also addressed getting the script into the environment. When the script already exists as a file, it can be loaded with the Choose file button.